An editor trained in film is drafting prompts for an AI presenter and reaches for the language of a shot list. She writes that the camera slowly zooms in during the pitch and pulls back at the end, fearing that the clip will otherwise look frozen.

The QuickDesign skill's UGC video pipeline tells the agent to leave such wording out. No prompt should contain camera-motion verbs, and the examples that it gives are "slowly zooms in", "pulls back" and "static hold". An instruction to keep still is therefore barred along with instructions to move.

The skill's reason is that Seedance 2.0, the model the pipeline assumes, produces natural micro-motion on its own, including breathing, head turns and gestures. The fuller explanation is in `../references/first-frame-not-camera-motion.md`.